# Troubleshooting Claude Code: Sign-In, Permissions and Proxies

**Symptom: an error says Claude Max, Ultra, or Pro is required, although your organization has a Team or Enterprise plan.**
The wrong login method was chosen on the Claude Code setup screen. Run `/login` again and pick the account tied to your primary work email address.

**Symptom: a colleague on a Claude Console account needs access, and someone suggests making a key for them.**
Skip the key, because API keys should not be created manually in the Claude Code workspace. The colleague needs membership in the Console organization with a Claude Code User or Developer role. After that, they run `/login` in Claude Code and select the intended Console account.

**Symptom: Claude Code ignores an allow list.**
Permissions work by pattern matching against entries in `.claude/settings.json` or `settings.local.json`, and the wildcard syntax can be tricky. A pattern like this one should work, yet it may need to match the exact command:

```
"Bash(atlassian-api:*)"
```

Inspect the global file at `~/.claude/settings.json` as well as the local settings files. Rather than guessing at patterns, you can answer prompts with "Yes, and don't ask again for similar commands" and let the permissions accumulate step by step.

**Symptom: Claude Code fails behind a corporate proxy such as LiteLLM.**
Corporate proxies are supported provided that they support the Anthropic API spec, so confirm that first. In restricted environments, port restrictions are a common cause of trouble and are worth checking next.